Slow decisions are the result of having too many layers of management, according to one of the healthy org benchmarks in Anthropic's human-resources plugin. For an organization of 500 people, the range it counts as healthy is 4-6 management layers. The benchmark comes from org-planning, the plugin's skill for headcount planning, org design and team structure optimization, in the knowledge-work-plugins repository on GitHub.